The Model Context Protocol (MCP) project is run under a formal governance model. That model sets out how the project is organized and how its decisions are made. It has two stated aims: to keep decision-making transparent and to ensure that the community can participate in the project.